The binder-gauntlet skill in Anthropic's anthropics/life-sciences repository has two principles about reporting on designed binders. "Not run ≠ passed" means that anything left unchecked is listed as not checked, along with the reason. "Reject in the open" means that candidates dropped on the evidence remain part of the deliverable, each with its reason. The skill also asks for a running "set aside, and why" log from the first round onward, which becomes topic 8 of the validation dossier.